**`BetaManagedAgentsSessionEvent` and `BetaManagedAgentsSessionEventType`**

`BetaManagedAgentsSessionEvent` is the union type for all event types in a session of the beta Claude Managed Agents API. A related type, `BetaManagedAgentsSessionEventType`, is the `type` of a session event: a string whose values include `"user.message"`, `"user.interrupt"` and `"user.tool_confirmation"`. The first describes the events themselves, and the second lists their `type` strings.

```
BetaManagedAgentsSessionEventType =
  "user.message" or "user.interrupt" or "user.tool_confirmation" or 38 more
```